**The Tier 4 gate in `custom-connector`**

Tier 4 on the access ladder of the `custom-connector` skill, part of Anthropic's Claude for Manufacturing plugin, is a read-only database view. When someone says "just query the production database," the skill has Claude decline direct access, name the outage risk, and supply a draft read-only `CREATE VIEW` definition in the same turn. The view is scoped to the entities named in Step 2. It must appear in the reply itself as a SQL block the DBA can read, not only as a file written to disk, because declining without the draft hands the work back.